# How to draft an MCP SEP file and check its rendering

These steps are for authors of a Specification Enhancement Proposal (SEP), the design document used to propose a feature or process for the Model Context Protocol (MCP).

**1. Work in the right directory.** SEP files belong in `seps/` in the modelcontextprotocol/modelcontextprotocol repository. The git history of your file serves as the record of the proposal.

**2. Follow the template.** `seps/TEMPLATE.md` opens with a preamble. After it come, in order, Abstract, Motivation, Specification, Rationale, Backward Compatibility, Security Implications and Reference Implementation. Aim for about 200 words in the Abstract.

**3. Put effort into the three sections that argue the case.**

- Motivation: a proposal can be rejected for insufficient Motivation alone.
- Specification: write enough detail that independent implementations can be built from it and interoperate.
- Rationale: set down the alternatives you considered, the objections people raised and the evidence of consensus.

**4. Render and verify.**

```bash
npm run generate:seps
npm run check:seps
```

The first command renders the SEP files into `docs/seps/`. The second confirms that the rendered pages are current.

**5. Compare against a finished proposal.** SEP-2567 is a Standards Track SEP that reached Final, and it works as a model to read alongside your draft.

**If you decide to stop.** Withdrawal happens at the author's request. You can set the status to `withdrawn` yourself, or your sponsor can, the sponsor being the Maintainer or Core Maintainer who acts for the group backing your SEP. Other status changes go through the sponsor.